Quarterly dependency day arrives at a company that makes aquarium-maintenance software. The last item is the sandbox where Claude Opus 5.6 works out water-change schedules, and the developer wants the most recent release without rewriting the code that displays results.

The newest version of the code execution tool is `code_execution_20260521`. Moving to it from either of the other current versions, `code_execution_20250825` or `code_execution_20260120`, means updating the `type` string, shown here for the Python SDK:

```python
tools=[{"type": "code_execution_20260521", "name": "code_execution"}]
```

All three current versions return the same documented response blocks, so the display code can stay. Every supported model accepts all three, although on Claude Haiku 4.5 the newer two behave like `code_execution_20250825`, because programmatic tool calling and REPL state persistence aren't available there. Migrating from the legacy `code_execution_20250522` is a different case, since its result block types change.